**So the parse of my accumulated tool input failed. What is my agent loop supposed to do next?**

Tell Claude about the failure. With fine-grained tool streaming on the Claude API (`eager_input_streaming` set to `true`), the server does not buffer or validate tool input, so the string you accumulate might be invalid or incomplete JSON. You cannot run the tool on such input. Send back a `tool_result` block with `is_error` set to `true`, with the raw string wrapped under an `INVALID_JSON` key and serialized as its `content`.

One case is handled differently. A call to a strict tool can end with its content block still open and its input cut short. That call gets no error report; leave it out of your next request.